Fatima's MCP server asks users to confirm a delivery slot, and her code records only yes or no. A person who closed the dialog without answering is logged the same way as one who refused.

The Model Context Protocol 2026-07-28 schema distinguishes these cases. When a server asks the user for information with an `elicitation/create` request, the client returns an `ElicitResult` whose required `action` field takes one of three values. `"accept"` means that the user submitted the form or confirmed the action. `"decline"` means that the user explicitly declined. `"cancel"` means that the user dismissed the request without making an explicit choice.

Fatima needs three branches instead of two. A refusal arrives as `{"action": "decline"}`, whereas a closed dialog arrives as `{"action": "cancel"}`.